The Investigation phase in the grades 3–5 science structure of Anthropic's `k12-lesson-plan-creation` skill is where students gather evidence. It can be a lab, a data analysis or a scientific text analysis. Students receive a clear SEP (science and engineering practice) role, which is planning an investigation, analyzing data or constructing an explanation from a text, and they record data in a structured format. The lesson plan names three or more look-fors, with specific student behaviors and teacher moves.